Survey exports uploaded to a community polling tool are analyzed by Claude with the code execution tool. When a long analysis halts midway, the developer's code removes any tool call that lacks a result, on the theory that it is broken, and starts the follow-up with no reference to the earlier working files.

Both habits should go. A Claude Messages API response with `stop_reason: "pause_turn"` means the server-tool loop hit its iteration limit. To continue, the response's `content` is returned unchanged as an `assistant` message, and that includes any `server_tool_use` block (a call to a server tool) that has no result block yet.

When the response has a `container`, the follow-up also sends that container's ID so that the turn keeps its files. The request reuses the same `tools` and adds no user message. With Resumable Messages (beta) enabled, the resumption token continues the turn instead.